**Manual controls for MCP URL mode elicitation**

Manual controls are a recommended client feature for URL mode elicitation in the Model Context Protocol (MCP), specification 2026-07-28. URL mode sends the user to an external URL for an interaction outside the client. Clients SHOULD let the user retry the original request, cancel it, or otherwise resume interacting with the client. The requirement level is SHOULD, not MUST.